Photos in a used-bike marketplace arrive as tall portraits, wide panoramas and everything between. When the site's developer shows listings as cards inside a chat, the cards look ragged and the bikes sit off-center.

The build-mcp-app skill in Anthropic's mcp-server-dev plugin advises normalizing image shapes server-side when a data source returns wildly varying aspect ratios. MCP app widgets, the interactive components rendered in chat, can't load remote images reliably, so the server inlines them as `data:` URLs. Before fetching an image for that inlining, the server should rewrite it to a predictable variant, for example a square-bounded one.

The second step happens in the widget. Its image container gets a fixed `aspect-ratio` plus `object-fit: contain`, so everything sits centered.